**Status column on the close packet Reconciliation sheet**

The Status column belongs to the Reconciliation sheet, which compares ledger deposits with processor settlements in the close packet workbook from the month-end-prep skill of Anthropic's small-business plugin. It takes one of five values, and each has a fill color:

- `RECONCILED`: green fill
- `DATE_MISMATCH`: yellow fill
- `UNRECONCILED_IN_LEDGER`: yellow fill
- `MISSING_IN_LEDGER`: red fill
- `UNMATCHED_DEPOSIT`: red fill